**My understanding is that GoPlus AgentGuard only scans skills and does nothing once an agent is running. Is that right?**

No, skill scanning is just one of its four jobs. The Claude plugin marketplace listing calls GoPlus AgentGuard an AI-agent security framework and says it exposes MCP (Model Context Protocol) tools for these purposes:

1. Scanning skills.
2. Looking up and managing a trust registry.
3. Evaluating runtime actions against policy.
4. Simulating Web3 transactions.

The third job contradicts your assumption directly, because it concerns actions at runtime and checks them against policy. Trust registry management and Web3 transaction simulation also go beyond scanning skills.